# Recipe: download, encode and send an image to Claude in Python

**Use it when** your own code should fetch a picture and place its data inside a Messages API request.

**Ingredients:** the `anthropic` Python SDK, the `base64` module, `httpx2` for the download, and the address of a JPEG.

**Method**

1. Fetch the bytes, encode them as base64 and decode the result to a UTF-8 string.

```python
import base64
import httpx2

image_url = "https://platform.claude.com/docs/images/vision-example.jpg"
image_data = base64.standard_b64encode(httpx2.get(image_url).content).decode("utf-8")
```

2. Wrap the string in an image block. The `base64` source names its `type`, states the `media_type` and carries the string in `data`.

```python
image_block = {
    "type": "image",
    "source": {"type": "base64", "media_type": "image/jpeg", "data": image_data},
}
```

3. Put the block and the question into one user message, with the picture ahead of the text, as Anthropic's vision example does.

```python
import anthropic

message = anthropic.Anthropic().messages.create(
    model="claude-opus-5-6",
    max_tokens=1024,
    messages=[{
        "role": "user",
        "content": [
            image_block,
            {"type": "text", "text": "What is in the above image?"},
        ],
    }],
)
print(message)
```

**Substitution.** To pass the address instead of the data, replace step 2 with a shorter block and drop step 1's download:

```python
image_block = {"type": "image", "source": {"type": "url", "url": image_url}}
```

This `source` has only `type` and `url`, with no `media_type` or `data` field.

**Serving note.** Anthropic's example runs both variants back to back to display the two options. They ask an identical question about an identical picture, so choose one and make a single request.